Trusted sources only: that is the boundary a member should set when letting Claude browse or reach the web. Restricting access this way is a precaution against prompt injection, an attack that hides instructions in material Claude reads, and a risk that persists despite model training and content classifiers. The recommendation belongs to Cowork on Team and Enterprise plans with Chat and Cowork shown separately, whose agentic nature and internet access are what give it unique risks.